A medical writer has reached the part of a protocol that says who decides whether the treatment caused a participant's problem, and on what basis. He would like starter wording and a set of categories.

Section 8.3.3.2 of the NIH/FDA protocol template in the clinical-trial-protocol skill, held in Anthropic's anthropics/healthcare repository, supplies example text to customize as needed. In it, the clinician who examines and evaluates the participant assesses each adverse event's relationship to the study intervention, based on temporal relationship and clinical judgment. The degree of certainty about causality is then graded on one of two alternative scales, which the example separates with "OR". The two-category scale is Related and Not Related. The five-category scale is Definitely Related, Probably Related, Potentially Related, Unlikely to be related, and Not Related. The writer keeps the scale that suits the trial and deletes the other.